**What's the right order for retiring our Google Cloud bucket from Enterprise Frontier Safeguards?**

*We keep our Sealed Safety Data in our own Google Cloud bucket and want to wind it down. Can I just start pulling permissions?*

No, permissions come last. Enterprise Frontier Safeguards (EFS, in beta) can lose data if you retire a customer-owned bucket out of order. The sequence is:

1. Move every workspace off the bucket, in the Claude Console or through the Admin API.
2. Send test requests from each workspace and keep listing the bucket until nothing new arrives.
3. Stop any pipeline that applies the Terraform setup file, talk to your Anthropic account team, and wait until they confirm Anthropic is done with the bucket. Then remove Anthropic's grants and nothing else.